A firmware engineer at a sensor maker spent his spare hours on a clever mechanical latch. The technical checks turned up no problems, yet the screening memo recommended against going further, and he wants to know how that can happen. The explanation is in the invention-intake skill of the ip-legal plugin, part of Anthropic's claude-for-legal repository. The skill reads the company's technology areas of interest from the practice profile, meaning where the company files patents and where it does not. It says that an invention outside those areas is often a decline even if the technical screen is clean. The word is "often," so this is a tendency and not a rule. A DECLINE verdict from the skill has to state its concrete reason, and the result is a first-pass screen, not a patentability opinion.